**We've built calendar automations before and got burned by availability suggestions. My understanding is that in Anthropic's Small Business plugin, Claude isn't meant to offer a time just because a suggestion tool said it was open, and has to look at the real calendar first. Do I have that right?**

You do. The plugin's chain-seams guide states the rule this way: "Never propose or book a time on a suggestion tool's answer alone." The steps it gives Claude come in order. Claude reads the actual events for the candidate day, confirms that the window is clear, and only after that puts the time in front of the owner. The rule covers proposals as well as bookings. The guide's reason is that `suggest_time` can report a day with a real conflict as available.